Whether Claude Code waits for you to trust a folder before honoring an `allow` permission rule depends on which file holds the rule and on git tracking. Rules in the committed `.claude/settings.json` need the trust step. Rules in a `.claude/settings.local.json` that git doesn't track skip it, because that file belongs to you. A local file that git does track loses this treatment and is held to the same check, which is called workspace trust.